**The agent as the first object in Claude Managed Agents**

Claude Managed Agents is a beta part of the Claude API, and its agent and session endpoints require the header `anthropic-beta: managed-agents-2026-04-01`. An *agent* is a saved configuration, created with `POST /v1/agents` (CreateAgent). Every flow begins there, because a session cannot be created without an agent that already exists.

Six endpoints cover the agent's life:

| Method | Path | Operation |
| --- | --- | --- |
| `GET` | `/v1/agents` | ListAgents |
| `POST` | `/v1/agents` | CreateAgent |
| `GET` | `/v1/agents/{agent_id}` | GetAgent |
| `POST` | `/v1/agents/{agent_id}` | UpdateAgent |
| `POST` | `/v1/agents/{agent_id}/archive` | ArchiveAgent |
| `GET` | `/v1/agents/{agent_id}/versions` | ListAgentVersions |

No `DELETE` row appears in the table, since agents have no delete endpoint.

UpdateAgent changes the configuration, and its `version` field is optional. A caller that supplies `version` (1 or higher) gets optimistic concurrency: the write is refused with HTTP 409 if that version doesn't match. A caller that leaves `version` out makes an unconditional update, and the last write wins.

ArchiveAgent ends the agent's life. The archived agent is read-only. Sessions that already use it continue, but no new session can reference it. The API offers no unarchive operation, so archived is the terminal state.